**Q: What kind of analytics do I get for my MCP server once it's in the Claude directory?**

After the server is published, look at its **Overview** and **Usage** tabs in the developer portal (claude.ai/directory/manage). Between them they show:

- a health badge summarizing recent reliability
- topline usage numbers
- an error breakdown
- usage split by Claude product
- usage split by tool

These appear for directory-listed remote MCP servers that have been published, and health in particular shows up only after publication. The metrics are in beta, are computed once a day from directory usage, and can lag by up to 24 hours.